Ibrahim is a developer supporting a CEO and a CFO who both want to read an agent's proposed office-expansion steps before anything happens. Right now he copies the proposal out of his notebook output and pastes it into an email, and old proposals vanish when he reruns the cell.

With the Claude Agent SDK, he can generate the proposal in plan mode (`permission_mode="plan"`), where the agent outlines steps without modifying files or running commands, then capture the plan in his own code and save it to a persistent markdown file. Plans are valuable artifacts for review and decision-making, and a saved file lets stakeholders read one before approving execution. His capture code should check several places, since the agent may deliver the plan as direct text, through the Write tool, or in Claude's internal plan directory.